The **Artifacts** setting in **Organization settings > Artifacts** (https://claude.ai/admin-settings/artifacts) is the one to check when a Claude Science result opens as text on a Team or Enterprise plan in Claude. A user who sees text instead of an interactive viewer should ask an Owner of the organization to confirm that **Artifacts** is on.